**Q: Getting 404 from `/v1/organizations/claude_code/managed_settings/configuration`. URL is right. Why?**

A correct URL can still return `404` on this endpoint, for two reasons. The first is a missing beta header. Every request to the Claude Code Managed Settings API must include:

```
anthropic-beta: ce-claude-code-managed-settings-2026-10-06
```

The second is that your organization isn't enabled for the beta. The Claude Code Managed Settings API is in beta and available to Claude Enterprise organizations only, and a request from an organization that isn't enabled gets `404` even when the header is present. Check the header first. If it's there and spelled exactly as above, confirm that your organization is on Claude Enterprise and has been enabled for this beta.